An IT administrator at a publishing group has been asking each subsidiary to email a list of the pages, slide decks and dashboards their staff built with Claude. Half the lists never arrive. Anthropic's Compliance API has a List Code Artifacts endpoint that returns Artifacts owned by organizations under the parent organization. It is a GET request, and the documented example sends no query parameters and no request body:

```
GET https://api.anthropic.com/v1/compliance/apps/code/artifacts
```

With no `limit` given, a page holds at most 20 results, so she follows `next_page` until it is absent. The listing leaves out Artifacts that were permanently deleted, removed by data retention, or owned by a since-deleted child organization. Artifacts in a chat message's `artifacts` field are a separate resource and are not returned either.